Tom builds custom furniture and calls his pieces "made to be handed down." He wants drafts that sound like him, but he has not connected his email yet and assumes there is nothing for Claude to learn his style from.

His website already provides a sample. During onboarding with Anthropic's Small Business plugin, the smb-onboard skill tells Claude to extract the words a business uses for its own work, and those words feed the plugin's voice profile file, `shared/voice-profile.md`, directly. The skill's reasoning is that site text is real copy in the owner's own hand, available even before any email is read. The phrases Tom wrote on his homepage and about page can therefore go into the voice profile from the start.